**What's a safe Python way to pull the search query and call ID out of Claude's response?**

Iterate over `response.content` and pick the block whose type is `tool_use`, which is the block representing Claude's tool call. Its position varies, so it isn't always first. Guard against `None`, read the query from `tool_use.input["query"]`, and echo `tool_use.id` in your reply. Here `response` comes from `client.messages.create` in the Messages API, and `search_knowledge_base` is your own function returning `search_result` blocks:

```python
from anthropic.types import ToolResultBlockParam

tool_use = next((block for block in response.content if block.type == "tool_use"), None)
if tool_use is not None:
    tool_result = search_knowledge_base(tool_use.input["query"])
    reply = ToolResultBlockParam(
        type="tool_result",
        tool_use_id=tool_use.id,
        content=tool_result,
    )
```

The `"query"` key matches the property defined in the tool's `input_schema`.